A health plan needed to coordinate non-emergency medical transportation across tens of thousands of member requests, and it received a working demo agent built in days. The builder was League, a North American healthcare company that uses Claude Enterprise. Anthropic's case study lists this alongside a customer implementation that landed two months early. League CTO Dan Galperin contrasted the working prototypes the company now brings to customers with the PowerPoint or Figma prototypes it brought in the past.